Kenji's dashboard reports that nothing awaits a reply, although Anthropic is waiting for his team's response on several flagged-message cases. His code compares each case's status with the string `"open"`, and the comparison never matches. In a response from List Review Cases (`GET /v1/compliance/review/cases`, a beta Claude API endpoint), `status` is an object and not a plain string:

```json
"status": {
  "type": "open"
}
```

He needs to read the `type` inside `status`. `open` means that Anthropic is waiting for a response, and `closed` means that it has stopped waiting. A closed status also carries a `reason` object, whose `type` is `responded`, `window_ended` or `ended_by_anthropic`. New reason values can appear, so his code should accept unknown ones. The `status` query parameter is different: it takes the plain value `open` or `closed`.